**The `surface` field of `$.ui.mount`**

`surface` is a field in the object that a Claude Code mod test passes to `$.ui.mount`, the call that draws a render site through the mod's `ui.render` hook. It names the app to draw for, such as `'terminal'` or `'desktop'`. A loop over the values lets a single TypeScript test cover both apps. Below, `PANE` holds everything else that Claude Code would pass to the hook.

```typescript
const PANE = {
  plugin: 'hello-tabs',
  component: 'Pane',
  requestId: 'hello-tabs',
  viewport: { columns: 100, rows: 30 },
  props: {
    title: 'Hello tabs',
    isFocused: true,
    bodyColumns: 60,
    placement: 'inline',
    scroll: { offset: 0, bodyRows: 10 },
    view: {},
  },
} as const

// Inside the test body
for (const surface of ['terminal', 'desktop'] as const) {
  const ui = await $.ui.mount({ ...PANE, surface })
  /* press and check */
  await ui.unmount()
}
```